A freelance programmer is using a client's years-old Zoom app as the model for a new one. The old settings include a token for confirming the app's endpoint, and he is unsure whether the new build should rely on it.

That old setting is `ZOOM_VERIFICATION_TOKEN`. The webhooks skill of the Zoom plugin, a partner-built Claude plugin in the anthropics/knowledge-work-plugins repository, marks it "Legacy only" in its environment-variable reference. It is used for legacy endpoint verification, and its value comes from a legacy Marketplace field found in older app configurations.

For a current implementation, the plugin says to prefer `ZOOM_WEBHOOK_SECRET`, the Secret Token. This required variable is used for HMAC signature verification of webhook payloads, the event messages Zoom sends to an app. The programmer gets its value from Zoom Marketplace -> Event Subscriptions -> Secret Token and builds the new app around it.